**Update Plugin**

Update Plugin, in the Claude platform's beta organization Plugins API, changes which stored version of an organization-owned Plugin is served to members:

```
POST /v1/organizations/plugins/{plugin_id}
```

Rolling back to an earlier version is one use. The call pins the served version. After that, later uploads through this API are still stored, but they no longer change what members are served. Pinning cannot currently be undone, either through the API or in claude.ai.